**Human-in-the-loop review in MCP sampling**

Human-in-the-loop review occurs at two points in the Model Context Protocol (MCP) sampling message flow. First, the client presents the server's sampling request to the user, who approves or modifies it before it is forwarded to the LLM. Second, the client presents the LLM's generation to the user, who approves or modifies it before it is returned to the server. Sampling, where servers request completions via clients, is deprecated as of protocol version 2026-07-28. New implementations SHOULD NOT adopt it, and existing ones SHOULD migrate to direct LLM provider API integration.